**Core record types in the Salesforce REST API: accounts, contacts, users and campaigns**

Anthropic's claude-tag-plugins repository on GitHub holds plugins that connect @claude to common SaaS services, one plugin per service. Its salesforce plugin includes a skill named salesforce-api, whose endpoint and SOQL reference lists the fields most commonly used on several sObjects, the object types such as `Account` that the Salesforce REST API reads and writes.

Seven fields are present on every sObject, according to that reference: `Id`, `CreatedDate`, `CreatedById`, `LastModifiedDate`, `LastModifiedById`, `SystemModstamp` and `IsDeleted`. The per-object lists below leave these out, since they apply to all types alike.

For `Account`, the common fields are `Name`, `Industry`, `Type`, `AnnualRevenue`, `NumberOfEmployees`, `BillingCity/State/Country`, `Website`, `Phone`, `OwnerId` and `ParentId`. A `Contact` splits its name into `FirstName` and `LastName`, and also carries `Email`, `Phone`, `Title`, `AccountId`, `OwnerId` and `MailingCity/State/Country`. The two objects therefore label their address fields differently, with a billing prefix on the account and a mailing prefix on the contact, while both have `Phone` and `OwnerId`.

`User` and `Campaign` overlap in two of their listed fields, `Name` and `IsActive`. The rest of the `User` list is `Email`, `Username`, `Alias`, `ProfileId` and `UserRoleId`. The rest of the `Campaign` list is `Type`, `Status`, `StartDate`, `EndDate`, `BudgetedCost` and `ActualCost`.

These lists cover common fields only. The full schema of an object comes from `GET /sobjects/{type}/describe`, a call that the reference describes as heavy and recommends caching.